**Q: Can several agents work together on one job in Claude Code, or am I stuck with one at a time?**

A: Claude Code 2.1.32, released on February 5, 2026, added a feature for this called agent teams, meant for multi-agent collaboration. It shipped as a research preview, and it required opting in by setting an environment variable to `1`:

```bash
export CLAUDE_CODE_EXPERIMENTAL_AGENT_TEAMS=1
```

Keep token use in mind before you turn it on, because the release described agent teams as a token-intensive feature. If you are unsure whether your installation is recent enough to include it, run `claude --version` and check that you have 2.1.32 or later.